**I assumed Subtext has no privacy controls, and that an agent reading production sessions just gets everything. Am I wrong?**

That assumption is mistaken. Subtext, the session replay product for agents in the Claude marketplace, lists privacy features under the heading "Privacy built for production." Its listing describes two kinds. The first is a set of precision tools that agents use to mask or exclude sensitive fields. The second is agent-friendly DLP (data loss prevention) scanning tools, which are offered over MCP, the Model Context Protocol through which agents call external tools. Both are aimed at the agent itself, so the agent is the one that works with the masking, exclusion and scanning tools.